**The maintainer just released a fix for one Claude Code plugin I rely on. How do I get it right now instead of waiting for auto-update?**

You have two routes. During a Claude Code session, run `/plugin`, go to the **Installed** tab, open the plugin, and select **Update now**. If you'd rather stay in your shell without starting a session, run `claude plugin update <plugin>@<marketplace>`, where the part after `@` is the name of the marketplace the plugin came from. For a plugin called `formatter` from a marketplace named `your-org`, that looks like this:

```bash
claude plugin update formatter@your-org
```

Both routes update only the plugin you picked.